`networking`, the field that controls a sandbox's outbound access in Claude Managed Agents (beta), should be set explicitly in API requests. A request to create a cloud environment that omits it gets `unrestricted`, meaning full outbound access except for a general safety blocklist. The Claude Console has a different starting point: its form for creating an environment opens with **Limited** selected and nothing else allowed.